You use fast mode with Claude Opus 5.5 on Microsoft Foundry and are planning a move to Claude Opus 5.6. On that platform, speed comes from the deployment you call, not from a `speed` value in the request. If standard speed suits the workload, point it at a `claude-opus-5-6` deployment. If the workload still needs fast mode, keep calling the one named `claude-opus-5-5-fast`.